**WebVideoSDK.default: the CDN export of the Zoom Video SDK for Web**

`WebVideoSDK.default` is the name under which the CDN build of the Zoom Video SDK for Web is exported. It is not exported as `ZoomVideo`. The Zoom plugin's video-sdk/web skill records this under its "CDN vs NPM" learning and adds a warning: some networks or ad blockers may block `source.zoom.us`. Its advice is to allowlist that domain or to use a permitted fallback strategy.